**Turning on automatic caching can't hurt, right? Each of my Claude API calls is the same few-shot examples plus one unrelated question, never a follow-up.**

It can cost you extra here. Automatic caching (top-level `cache_control`) puts its breakpoint after the last cacheable block, which in your prompts is the one-off question. Every request then pays the cache write premium on bytes that no later request reads back, a pure surcharge. The same applies to any prompt ending in unique per-request content, such as retrieved rows or per-request context.

Use an explicit marker where the shared portion ends, and leave the varying part unmarked:

```json
"messages": [{"role": "user", "content": [
  {"type": "text", "text": "<few-shot examples>", "cache_control": {"type": "ephemeral"}},
  {"type": "text", "text": "<one-off question>"}
]}]
```